How much rework does a beta feature cost? The lead of a security-scanning startup needs an estimate. Her agent answers slow scans with a placeholder and delivers findings later, and she fears that moving to the beta endpoint for server-side `fallbacks` means losing that pattern.

The pattern is async tools on the Claude Messages API: a first `tool_result` with `status: "running"`, a later one for the same call, and the wait tool (`wait_20261101`) that Claude calls when it has nothing else to do or say. In the Python and TypeScript SDKs, the beta types include both `status` and the wait tool. The program therefore changes in two places: the call becomes `client.beta.messages.create`, sent with the beta feature's header, and the type names change, for example to `BetaToolResultBlockParam` in Python or `Anthropic.Beta.BetaToolResultBlockParam` in TypeScript. Async tools themselves need neither the beta call nor a header.